Late on a Friday, a site reliability engineer is asked to switch a colleague's Anthropic spending cap from monthly to weekly. It looks like a one-word edit, and he wants to know what could go wrong over the weekend.

The edit is a replacement. For the `anthropic_beta_spend_limit` resource in the Anthropic Terraform provider (public beta), neither `scope` (what the limit applies to) nor `period` (the window it resets over) can be updated in place. Changing either one destroys and re-creates the resource, and Terraform deletes the old limit before it creates the new one.

```terraform
period = "weekly"
```

If the create fails, neither limit is in place until the next successful apply. One way this happens is that the API refuses the new `period`, since not every organization can use every period. He should watch the apply finish, and correct and reapply at once if it fails.